Anthropic's guide "Deploying Claude across your organization: How Anthropic uses Cowork" names three customers that are running Claude Cowork in production: Thomson Reuters, Zapier, and Jamf. It introduces them with the word "including", so the three are given as instances of such customers. Examples from these companies sit alongside examples from Anthropic's own finance, legal, sales, and product teams.